**`CountTokens` and the token exchange skip `headers:`**

Amazon Bedrock's `CountTokens` call goes out from the Claude apps gateway without the upstream's `headers:`, the fixed headers set in `gateway.yaml` (Claude Code v2.1.277 or later on every replica). The gateway makes this call for `/v1/messages/count_tokens` and for a request the client abandoned. A proxy in front of Bedrock therefore has to pass `/model/{id}/count-tokens` without those headers. The Workload Identity Federation token exchange doesn't carry `headers:` either.